Do you need an outside organization and project links to attribute requests to end customers on Google Cloud? It depends on the offering. If profiles come from a Claude API organization or a Claude Platform on AWS organization, and each sending project is linked to it, you are following the setup for Claude Models on Google Cloud (Google managed). If profiles sit in your own organization on the platform, that is Claude Models on Google Cloud (Anthropic managed).